"Automatic context compaction" and "Session memory compaction" are two Claude Cookbook recipes on compacting long conversations. The first, by Pedram Navid (November 2025), manages context limits in long-running agentic workflows by automatically compressing conversation history. The second, by Joe Shamon (January 2026), manages long-running Claude conversations with instant session memory compaction, which it achieves with background threading and prompt caching.